Interviewers share their scores first, before any discussion, and then spend the debrief on the scores where they diverge. The scores come from a rubric with 1/3/5 anchors, descriptions of what earns each rating, written for the particular role, here a payments product manager, instead of generic wording. This scoring and debrief approach appears in the sample interview guide within the worked example of job-post-builder, a skill in Anthropic's Small Business plugin.